**How do I track Claude Code use across my org? Any OpenTelemetry guidance?**

Two guides in Claude Code's organizational deployment references deal with tracking use. One is Team usage analytics, and the other is Monitoring with OpenTelemetry. Since you asked about OpenTelemetry specifically, the second is the direct match, while the first is the one to read for analytics on your team's usage. Both are linked from the reference list on Claude Academy's "Set up and govern Claude Code" page, which covers deploying Claude Code across an organization from setup through governance and rollout.